**Which diagnostic artifact can be attached to a report**

After replaying recorded conversations to see whether a model such as Claude Fable 5.2 drops `thinking` blocks, you may want to attach evidence to a report. The recordings themselves are end-user conversations. One artifact carries only request ids, statuses, entries, headers, digests, token counts and file names, without the messages. Before passing it on, search it for a fragment of your Claude API key or token. That artifact is the `--json` output of `drop_block_probe.py`.